Searching and reading Microsoft 365 mail, calendar entries, OneDrive files and SharePoint content from Claude Desktop became possible in third-party (3P) deployments on 2026-06-11. Setup had two parts: an administrator configured the connector from the Setup window's server presets, and users then completed a sign-in in their browser. The feature, shipped in version v1.12603.1, was the built-in Microsoft 365 connector, whose presets lost their Beta label in v1.14271.0 (2026-06-18).